**Q: I'm adding express admin setup to our Claude connector. What's the first request my authorization server will see?**

An OAuth authorization request for the setup scope. Express admin setup is the optional, recommended part of Enterprise Managed Auth (Claude Team and Enterprise plans) in which an administrator clicks **Connect** in Claude and approves one consent screen. Claude opens with this:

```http
GET /authorize?response_type=code
  &client_id=your-registered-client-id
  &redirect_uri=https://claude.ai/api/mcp/auth_callback
  &scope=ema_issuer:manage
  &resource=https://mcp.example.com
  &state=opaque-value
  &code_challenge=pkce-challenge&code_challenge_method=S256
```

`resource` names your MCP server's URL, `state` is an opaque value, and the PKCE challenge uses `S256`. Match the client ID and redirect URI in full before granting `ema_issuer:manage`, let only workspace administrators approve, and include `iss`, set to your metadata's `issuer`, in every redirect back to Claude.